**Q: I added the Sales plugin in Claude Cowork and noticed /call-prep. Do I need to explain to it how our deals work before it can produce anything, or is it basically an empty template?**

It isn't empty. The `/call-prep` skill in the Sales plugin prepares you for a sales call with account context, research on the attendees, and a suggested agenda. It is already structured to read the opportunity, the call transcripts and the plan, and then to write a sheet short enough to scan a minute before the call starts. You can run it as it ships. It is meant as a starting point, so you can tailor it to your own way of selling later, but that customization is not required to get a first sheet.